**Pilot plan: three weeks from first tester to live app**

This plan is for a Linked billing app on Claude Platform, where customers link their organizations to the app and are billed for its requests. The feature is part of the Claude Platform OAuth beta and might not be suitable for production use. The owning organization has invoiced billing, meaning that Anthropic invoices its API usage and it buys no prepaid credits.

**Week 1: recruit testers.** Invoicing earns no shortcut here. Add every pilot participant to the app's **Test users** list, because the approval page refuses anyone else, and the app receives `access_denied` if that person returns to it. Tell participants that testing uses real money and that each must set a monthly spend cap of $50 USD or less. **Continue without a limit** isn't offered yet. One participant asked for a $200 cap, which has to wait until the app is live.

**Week 2: clear the publishing prerequisites.** The list is short. Strike out domain proof, since an invoiced organization does none. Strike out the homepage, since publishing doesn't call for one. Leave the redirect URIs where they are, since the redirect URI rule doesn't cover this app. Keep client authentication on the list: it must be in place before anyone publishes.

**Week 3: publish and set editing habits.** The differences for invoiced billing begin at this stage. An Admin clicks **Publish app** and repeats the choice in the dialog box. Caps saved during testing stay in place, and customers can then raise or remove them. Warn everyone who edits the live app that the Console won't ask them to confirm: clicking **Save changes** stores an edit on the spot, and so does adding or deleting a logo.